**Q: In Claude Approvals, who's allowed to close the review threads a classifier opens, and does closing them change the outcome?**

Those threads are findings. A classifier can report findings as review threads, and a condition in `.claude/approvals.yml` can read the severity of the open ones as `.severity`.

A rule's `findings` key says who may close a finding, either by resolving its thread or with `@claude approvals resolve`. A person can lower `.severity` by resolving a finding only if a rule's `findings` key lists who may close findings.

Be careful about who goes on that list. Listed users can lower `.severity` and pass a failed review by closing findings with nothing fixed, so keep your `findings` lists short.